# Update, fork or params: changing course on an SDK message thread

A message thread (Claude Messages API beta, header `message-threads-2026-08-12`) stores a conversation server-side so that each turn sends only new messages. The SDK thread helper has three ways to change direction.

**Choose an update when the field may change mid-thread.** An update makes no request and stays in force for all later turns. Call `thread.update(...)` in Python, TypeScript and Ruby, `thread.Update(p => p with { ... })` in C#, `thread.update(b -> ...)` in Java or `$thread->update([...])` in PHP. Go assigns directly, as in `thread.Params.MaxTokens = ...`. After the thread's first response, the helper refuses a turn with a changed `system` or `tools`, and the API rejects a change to any fixed field, meaning one that must match the value stored with the thread.

**Choose a fork for an independent copy of everything.** `thread.fork()` (C# and Go `thread.Fork()`, PHP `$thread->fork()`, Ruby `thread.fork`) duplicates the conversation, fields and request options without sending anything. The fork's opening turn is a create request with the full conversation, and the two threads go separate ways from there. Updating the fork before that turn is one way to change `system`, `tools` or a fixed field.

**Choose the params when the history must be edited.** `thread.params` (C# and Go `thread.Params`, Java `thread.params()`, PHP `$thread->params()`) contains the helper's fields plus the whole conversation. Handing it to the method that creates a helper begins a new thread. Request options are missing from the params in every SDK but Ruby, so supply them again.

Two cases rule out a fork:

- **Dropping later turns.** A fork cannot branch from an earlier response. Use the params with `messages` shortened.
- **Changing `system` or `tools` on a model with preserved thinking.** A fork retains the thinking blocks. Use the params and omit those blocks.